**Which scope does the Hello World Zoom App need?**

The Hello World Zoom App quick start in the Zoom plugin, found in the anthropics/knowledge-work-plugins repository, adds one scope: `zoomapp:inmeeting`. You add it in the Zoom Marketplace (marketplace.zoom.us) by opening your app and going to the **Scopes tab**. It is the third of four Marketplace steps in that quick start. It follows copying the App Credentials into `.env` and filling in the Feature tab, and it comes before the local test in the Zoom client.